**Q: New to Claude Code on a Mac. I used `/rewind` to go back, and it told me some files were "skipped". Shouldn't it put everything back?**

Not always, when the sandbox is on. Claude Code 2.1.326 (November 16, 2026) changed the `/rewind` command on macOS, Linux and WSL so that, with the sandbox turned on, it leaves some files untouched and reports them as skipped.

A skipped file was not changed by the rewind, so it still holds whatever it held just before you ran the command. Read the report after rewinding and look at those files yourself if you expected them to return to their earlier state.